**Q: My team wants to ask Claude things like "What risk factors does this company have?" about a huge financial report. Someone suggested RAG, but what problem is it actually solving for us?**

The problem is one of delivery. The answer to your question sits somewhere inside a massive document, and Claude can answer effectively only if the right information from that document reaches its prompt. So the real question is how to get the right part of the report into Claude. Retrieval Augmented Generation (RAG) is a technique built for that challenge. Rather than sending the whole report with every question, a RAG application locates the most relevant sections and places those in the prompt. For your risk question, that means getting the material on risk factors in front of Claude.